The model ID `claude-opus-4-5-20251101` points to Claude Opus 4.5, which Anthropic deprecated on November 23, 2026. Deprecated status means that a model still functions, is no longer recommended, and is likely to be less reliable than an active model. The announcement fixed January 22, 2027 as the retirement date on the Claude API and named two recommended replacements, `claude-opus-5-6` and `claude-opus-5-5`. Its scope included `claude-opus-4-5`, the same model's ID without a date, so an application that uses either spelling has to migrate before that day.